Changing memory data from inside a `limited` cloud sandbox can fail with 403 in the Claude Managed Agents beta, and the wording shows why. For memory store, memory and memory version requests, a key owned by another organization produces `This credential's organization is not allowed from this sandbox or network.` as the opening of the message. The other requests that make a change produce one opening with `Requests sent from a sandbox with restricted network access are not allowed to create, change or delete memory stores or memories.` Such calls belong outside the sandbox.